Wen, a platform engineer at a media company, has an app that must reach resources in the company's Azure account, and she dislikes keeping long-lived credentials around. She also wants a ready-made way to add supporting services, and her team keeps its infrastructure definitions in Terraform.

The Claude marketplace listing for the Control Plane plugin speaks to each point. It says workloads, the apps running on Control Plane, reach AWS, GCP, and Azure through the user's registered cloud accounts without stored keys. Wen's app would therefore go through her registered Azure account, with no key stored. For supporting services, users can install them from the Template Catalog. And for her team's practice, a setup can be exported to Terraform. The plugin's tools include `browse_templates` and `export_terraform`.